**`order_by` and `order` on Get Cost By Dimension**

`order_by` picks what rows are sorted on in the Claude API's beta `GET /v1/organizations/analytics/cost` endpoint. Its values are `amount`, `list_amount` and `time`, with `amount` as the default. `order` gives the direction, `asc` or `desc`, and defaults to `desc`. The two metrics are `amount` (post-discount, pre-credit) and `list_amount` (list price, pre-discount), and selecting one ranks rows by it in that direction. Organizations with HIPAA readiness enabled get a 400 error from this endpoint.

```http
GET /v1/organizations/analytics/cost?starting_at=2026-09-01T00:00:00Z&group_by[]=model&order_by=list_amount&order=asc
anthropic-beta: analytics-usage-cost-2026-08-24
```